A developer who wants to learn to work with Claude on Google Cloud's Vertex AI can follow a Claude Academy course built for that platform. It opens with API access, moves to prompt evaluation and then prompt engineering techniques, and continues with tool use and Retrieval Augmented Generation. After those come Claude's features, the Model Context Protocol, and agents and workflows, with a final assessment at the end. The course is titled "Claude with Google Cloud's Vertex AI".